**Q: Salesforce says its output doubled with AI. Surely the bug count doubled along with it?**

Not according to Salesforce President and CTO Muralidhar Krishnaprasad. Speaking on Office Hours with Boris Cherny, in an episode about Salesforce engineers running teams of agents with Claude Code, he said: "In a matter of a month or two we could clearly see the output go up 2x, with quality being higher. It's not 2x more bugs or 2x more issues." By his account, then, the doubling became visible within a month or two, and quality rose during it.